**Q: The template lives inside my plugin, so `@./templates/foo.md` in my Claude Code command should find it, shouldn't it?**

No. A path like `@./templates/foo.md` is relative to the current directory, not to the plugin. The command-development reference in the plugin-dev plugin marks that form as bad and says to always use `${CLAUDE_PLUGIN_ROOT}` for plugin-internal paths. That environment variable, available in Claude Code plugin commands, resolves to the absolute path of the plugin directory. The reference contrasts the two forms:

```markdown
# Good
@${CLAUDE_PLUGIN_ROOT}/templates/foo.md

# Bad
@./templates/foo.md  # Relative to current directory, not plugin
```

Replacing `./` with `${CLAUDE_PLUGIN_ROOT}/` anchors the file reference at the plugin directory, and the path then works across different installations.